**Detecting programmatic calls when the request uses `code_execution_20260521`**

A client that declares the `code_execution_20260521` tool version and then looks for that same string in Claude API responses won't find its programmatic tool calls, meaning the calls that Claude's code makes from the code execution container. Responses label those calls with one fixed value, whichever version the request declared. The value to compare `caller.type` against is `code_execution_20260120`. This Python function checks a `tool_use` block held as a dict:

```python
def is_programmatic(block):
    return block["caller"]["type"] == "code_execution_20260120"
```